Gustavo runs a catering business on a Claude Team plan. A freelancer sent him three zipped plugins, and he wants his staff to have them without touching Git. A manual marketplace fits, since it takes uploaded files directly. Owners on Team and Enterprise plans manage plugins in Organization settings > Plugins & skills, with Cowork and Skills both enabled. He proceeds like this:

1. Click "Add," then select "Upload a plugin."
2. Keep "Upload to a new marketplace," which is auto-selected the first time. "Add to an existing marketplace" becomes a choice for later uploads.
3. Enter a marketplace name.
4. Drag the files in, or click the upload prompt and select a file, repeating for each plugin.
5. Click "Upload."

Each file must be a valid .zip under 200 MB.